**The `thinking` parameter on Claude Opus 5.6, Sonnet 5.6 and Opus 5.5**

The `thinking` parameter cannot switch thinking off on Claude Opus 5.6, Claude Sonnet 5.6 or Claude Opus 5.5, since thinking is always on for them. In a Claude API request, leaving the parameter out and sending `{ type: "adaptive" }` are equivalent. Sending `{ type: "disabled" }` returns a 400 at every effort level (`output_config.effort`), and a thinking budget returns a 400 too.